`date-time`, `date`, `time`, and `duration` are the four time-related string formats that Claude structured outputs support. Six more cover other kinds of strings: `email`, `hostname`, `uri`, `ipv4`, `ipv6`, and `uuid`. A format goes on a string schema:

```json
{ "type": "string", "format": "duration" }
```

All ten are available to JSON outputs and to tools with `strict: true`. Some schema rules and limits differ on Claude 5.5 and earlier models.